**Q: Exact `ant` command to kick off a dream over a store and some sessions?**

Anthropic's "Agents that remember" workshop for Claude Managed Agents starts one with `ant beta:dreams create`. A dream is a batch job that distills a memory store and past transcripts into a new store. The command sets `--model claude-opus-4-7`, passes one `--input` for the memory store (`$MEM`) and another for sessions, adds `--instructions`, and captures the dream ID with `jq`. The session list holds three seeded historical sessions (`$HIST1` to `$HIST3`) plus the two sessions run with memory attached (`$SES_C`, `$SES_D`).

```bash
DREAM=$(ant beta:dreams create \
  --model claude-opus-4-7 \
  --input "{\"type\":\"memory_store\",\"memory_store_id\":\"$MEM\"}" \
  --input "{\"type\":\"sessions\",\"session_ids\":[\"$HIST1\",\"$HIST2\",\"$HIST3\",\"$SES_C\",\"$SES_D\"]}" \
  --instructions "I am attending CwC, and I want to remember what I've learned." \
  --format json | jq -r .id)
```